Owen, a site reliability engineer, points Claude Code at `anthropic/claude-opus-4-8` on a gateway whose real context size differs from what Claude Code assumes. He set `CLAUDE_CODE_MAX_CONTEXT_TOKENS` to the right number of tokens, and nothing changed.

The cause is that his ID contains a Claude model name that Claude Code knows, so it resolves to that model. The same happens with `us.anthropic.claude-…-v1:0` and the dated `claude-sonnet-4-5@20250929`. A `[1m]` suffix makes no difference: `claude-opus-4-8[1m]` resolves to Opus 4.8 even when `CLAUDE_CODE_DISABLE_1M_CONTEXT` is set.

For any recognized ID, `CLAUDE_CODE_MAX_CONTEXT_TOKENS` is honored only if `DISABLE_COMPACT` is set too. Owen should weigh that before proceeding, because `DISABLE_COMPACT` switches off all compaction, meaning Claude Code will no longer compact his conversations at all.